Rafael handles promotions for a hotel group and starts a new campaign every few weeks: summer packages, wedding season, conference deals. Each time, he finds himself hunting for the brief template and brand material again so that Claude Cowork has them.

For someone who spins up campaigns regularly, a project is the fit. Rafael keeps his individual campaign folders, such as `Spring-Launch`, inside a parent folder named `Campaigns`. Creating a project from that parent folder keeps the brief template and brand voice attached as he moves from one campaign to the next.

The detail that matters is the level: he creates the project from `Campaigns`, the parent, not from one campaign's subfolder. For a single campaign, it is enough to put the strategy notes, template and brand guidelines in one folder and give Claude access to it in the Claude desktop app.